**Troubleshooting: `vault_credential.refresh_failed` arrived**

*Applies to:* `mcp_oauth` credentials in Claude Managed Agents vaults (beta, header `managed-agents-2026-04-01`). These credentials hold an end user's OAuth tokens for an MCP server.

**Symptom.** Your webhook subscription delivers `vault_credential.refresh_failed`.

**Cause.** The platform re-resolves credentials periodically and refreshes an expired `mcp_oauth` access token while doing so. This event means that the refresh could not be completed, owing to an invalid refresh token or an irrecoverable error from the OAuth server.

**Diagnosis.** Send `POST /v1/vaults/{vault_id}/credentials/{credential_id}/mcp_oauth_validate`, or use the Python SDK:

```python
validation = client.beta.vaults.credentials.mcp_oauth_validate(
    credential.id,
    vault_id=vault.id,
)
print(validation.status)  # "valid", "invalid", or "unknown"
```

The TypeScript method is `client.beta.vaults.credentials.mcpOAuthValidate(...)`.

**Resolution by top-level `status`.**

| `status` | Meaning | Next step |
| --- | --- | --- |
| `valid` | The token works. | Do nothing. |
| `invalid` | The grant is gone, or the OAuth server rejected the refresh with a 4xx. | Ask the end user to re-authorize. |
| `unknown` | A transient error occurred: 5xx, 429 or a network failure. | Wait and retry. |

**More detail.** The result is a `vault_credential_validation` object. It identifies the check with `credential_id`, `vault_id` and `validated_at`, and it carries `has_refresh_token` alongside `status`. Two nested objects explain the verdict. `mcp_probe` shows the MCP handshake step that failed, for instance `method` set to `"initialize"` with an `http_response` whose `status_code` is 401. `refresh` shows how the attempted refresh ended, for instance with a `status` of `"no_refresh_token"`. That nested `status` is separate from the top-level one, which is the field that determines your next step.